**Diagnosing `E: Unable to locate package claude-desktop`**

This apt error, seen when installing Claude Desktop on Linux (beta), can be narrowed down with three commands:

```bash
sudo cat /etc/apt/sources.list.d/claude-desktop.list
dpkg --print-architecture
sudo apt update
```

The first should show the `deb` line for Anthropic's repository; add the repository again if the file is empty or missing. The second should print `amd64` or `arm64`. The third should show no network or key error for `downloads.claude.ai`, since such an error means the repository was added but couldn't be reached or verified. If the repository is in place and reachable and the package still isn't found, install from a downloaded `.deb` file.